**Question: Code review flagged a hard-coded 20**

A constant in our repo reads "max strict tools = 20" with no comment. We're moving the service from Claude Opus 5.5 to Claude Opus 5.6. Does the number stay?

**Answer:** That constant matches the Claude Opus 5.5 limit of 20 strict tools per request. Claude Opus 5.6 has higher schema complexity limits and accepts 256 strict tools in a single request, so you can raise the value for that model. Make the limit depend on the model if any traffic still goes to Claude Opus 5.5, where 20 continues to apply. Add the extra tools in new conversations: on Claude Opus 5.6, changing the tools that precede a thinking block you send back returns a 400 error by default.